**Where are tokens, cost and timing in the Archive Session response?**

*I want to record spend and run time when I archive a Managed Agents session. Is it all under `stats`?*

No, most of it is under `usage`. The session returned by Archive Session in the Claude API's Managed Agents beta has a `usage` object with `active_seconds`, `input_tokens`, `output_tokens` and `cache_read_input_tokens`, plus three nested objects:

- `cache_creation`, with `ephemeral_1h_input_tokens` and `ephemeral_5m_input_tokens`
- `list_cost`, with `amount` and `currency`
- `server_tool_use`, with `web_fetch_requests` and `web_search_requests`

The `amount` is a string, as in `{"amount": "2500", "currency": "USD"}`. The separate `stats` object covers timing, reporting `active_seconds` and `duration_seconds`.